**Lesson: from two examples to twenty with Claude prompt caching**

Suppose Claude drafts replies to customer support tickets. Developers commonly show it one or two sample answers in the prompt. Prompt caching, which lets the Claude Messages API reuse a prompt prefix it has already processed, suits much larger instruction sets: extensive rules, procedures and examples. Including 20+ diverse examples of high-quality answers can give better performance than the usual pair.

The gain comes from the richer prompt and not from the cache. Caching leaves output token generation untouched, and a cached request gets the same response as an uncached one.

**Ordering the prompt.** Stable, reusable material is what belongs in the cache: system instructions, background information, large contexts and frequently used tool definitions. It performs best at the very start of the prompt.

```text
tone and policy instructions        same every time
escalation procedures               same every time
24 sample tickets with replies      same every time  <- cache_control here
current time                        varies
the new ticket                      varies
```

**Choosing the breakpoint.** A breakpoint is the block marked with `cache_control`. It goes on the final block that is identical from one request to the next, which here is the block of samples. The API writes to the cache only at a breakpoint. If the marker sat on the new ticket, the hash of the prefix would differ on every request and never match. The lookback, the API's search for an earlier cache entry, would not rescue the samples either, since it finds only entries that previous requests wrote at their own breakpoints.

**Checking the result.** Review the cache hit rate regularly, using `cache_read_input_tokens` in the response's `usage`, and revise the layout when the numbers call for it.